**Operator's log: egress gateway groundwork on AKS**

Deployment: self-hosted Claude Managed Agents on Azure Kubernetes Service (AKS), with past sessions. Task: prepare for `cma-egress`, the proxy that carries sandbox internet traffic.

**08:10.** Three cluster conditions call for preparation, and ours meets all of them. We met the AKS requirements for `gateway` mode, disabled node-level DNS on sandbox nodes (sandboxes that reach it fail their startup checks), and excluded sandboxes from our policy that allows cluster DNS.

**09:00.** Image pushed. Confirmed OpenSSL is 3.0 or later, then created the certificate authority under `umask 077` with `openssl req -x509 -newkey ec`: curve P-384, `-days 825`, subject `/CN=cma-server egress gateway`, and extensions including `basicConstraints=critical,CA:TRUE,pathlen:0` and `keyUsage=critical,keyCertSign,cRLSign`.

**09:15.** Loaded the material. Namespace `cma` has the TLS secret `cma-egress-ca`, with certificate and key. Namespace `cma-server` has a configmap of that name containing just `ca.crt`. One `openssl rand -hex 32` value went into the secret `cma-egress-gateway-key`, under `gateway-key`, in both namespaces.

**09:20.** Deleted `egress-ca.key` from my machine. That private key would let anyone impersonate any website to our sandboxes.

**10:30.** Copied the `/workspace` files we need. The next commands destroy them permanently for every session in the environment, finished or not. The old sandboxes have to go because they can't start their workers after the change.

```bash
kubectl -n cma scale deployment cma-dispatcher --replicas=0
kubectl -n cma delete sandboxwarmpools --all
kubectl -n cma delete sandboxclaims --all
```

A GKE cluster also needs `kubectl -n cma delete sandboxes --all`.

**10:50.** Repeated `kubectl -n cma get sandboxes,pods,pvc` until it found nothing. The dispatcher stays down until the `helm upgrade` that turns on the sandboxes' side starts it again.